Embedding or customizing a Zoom meeting flow and building something that records or processes a meeting in real time are handled as different jobs in the partner-built Zoom plugin for Claude. The plugin, part of the GitHub repository anthropics/knowledge-work-plugins, uses its entry skill `start` to direct each request. Bots, recorders and real-time meeting processors are sent to `build-zoom-bot`, while embedded or customized meeting flows are sent to `build-zoom-meeting-app`.